Priya maintains a small desktop assistant that reaches her team's inventory server over the Model Context Protocol (MCP). Both programs implement only modern MCP, meaning revision `2026-07-28` or later, where each request carries its version, identity and capabilities in `_meta`. She wonders whether her client has to ask the server which versions it supports before doing any real work.

It does not. A modern client works with a modern server, and calling `server/discover` first is optional. Her client can send any request straight away. If the server does not support the requested version, it answers with `UnsupportedProtocolVersionError`:

```json
{
  "jsonrpc": "2.0",
  "id": 1,
  "error": {
    "code": -32022,
    "message": "Unsupported protocol version",
    "data": {
      "supported": ["2026-07-28", "2025-11-25"],
      "requested": "1900-01-01"
    }
  }
}
```

The client then picks a mutually supported version from `supported` and retries the request.